Security posture history in the Activity Feed of Anthropic's Compliance API can have gaps, so a missing activity does not show that nothing changed. Changes made before the feed began recording these activities for the organization are absent, as are changes made while the Compliance API was off, and the feed never adds them later. In rare cases it also misses a change of any kind. The Security posture results endpoint supplies current results, although it can omit a control that an activity names.